Security researchers who identify and report potential vulnerabilities in good faith do work that Anthropic says it appreciates, and the company describes the security of its systems and user data as its top priority. Anthropic makes both statements at the start of the "Reporting security issues" part of the security policy for anthropics/claude-code-playground, a repository on GitHub.